While saving his agent's conversations to an object store, Kwame notices that some writes arrive with an extra value shaped like `subagents/agent-<id>` and others arrive without it. He starts writing a parser to split that value apart.

He can drop the parser. The value is the `subpath` field of a `SessionKey`, the address that the Claude Agent SDK passes to a `SessionStore` adapter for each transcript. A store should treat `subpath` as an opaque key suffix, meaning it uses the string as part of the key without interpreting it. The string follows the SDK's on-disk layout, which explains why it resembles a file path. It is set for subagent transcripts and sidecar files. When `subpath` is undefined, the key refers to the session's main transcript. The field has the same name in TypeScript and Python and is optional in both.